**Q: I keep mixing up two Zoom OAuth errors, `invalid_grant` and `invalid_client`. Which one means what, and how do I fix each?**

One points at the authorization code and the other at your app's credentials. According to the Zoom plugin's authentication guide in Anthropic's knowledge-work-plugins repository, `invalid_grant` is caused by an authorization code that has expired or has already been used. That code is the one Zoom sends to your callback after the user grants permission, and the fix is to restart the OAuth flow. The guide attributes `invalid_client` to wrong credentials, and its fix is to check the client ID and client secret that the app is using.